Every month a finance associate at a logistics company reports how many cloud Cowork sessions were started. She exports the whole history and trims it by date in a spreadsheet.

The Compliance API can bound the list by creation time. `GET /v1/compliance/apps/sessions/remote` lists remote sessions, the Cowork sessions that run in Anthropic-managed cloud environments, and accepts four range parameters in RFC 3339 format:

- `created_at.gte`: created at or after the time
- `created_at.gt`: created after the time
- `created_at.lt`: created before the time
- `created_at.lte`: created at or before the time

For March, an inclusive start and an exclusive end keep adjacent months from overlapping:

```http
GET /v1/compliance/apps/sessions/remote?created_at.gte=2026-03-01T00:00:00Z&created_at.lt=2026-04-01T00:00:00Z
```

A session can join the list some time after its `created_at`, so a count taken right at month end may be short.